Filling in the `anthropic-workspace-id` header on a Claude API request takes a `wrkspc_` workspace ID, and there are two ways to look one up. In the Claude Console, read the **ID** column at `platform.claude.com/settings/workspaces`, a page that covers the default workspace as well. From code, call the Admin API's List Workspaces endpoint. If the default workspace is missing from that endpoint's results, the parameter that adds it is `include_default=true`.